# Review comments on a proposed LLM gateway for Claude Desktop on 3P

An infrastructure team plans to roll out Claude Desktop on 3P (third-party) behind an existing LLM gateway. Sessions in the Claude and Code tabs run on Claude Code, which sends their requests to that gateway, so the reviewer checked its behavior against the gateway requirements before rollout.

**Proposal: remove unrecognized body fields.** This would strip the `cache_control` breakpoints that sessions send with each turn. Forward them, or translate them for the upstream provider. Without them, the provider reprocesses the whole conversation on every turn at full input-token cost, and latency rises.

**Proposal: add a per-request timestamp to the system prompt.** A system prompt or tool list that changes between requests defeats prompt caching in the same way. It also conflicts with the requirement to forward request content unchanged, which affects models with preserved thinking, where the provider ties each thinking block to the content that came before it.

**Proposal: reject unfamiliar header values.** The gateway has to accept the 1M context header value, which affects models marked as supporting 1M tokens. It also has to accept the per-turn control header value, which affects messages on newer models such as Claude Sonnet 5.5.

**Proposal: wrap upstream failures in a standard gateway error.** When the provider rejects a request, its status code and error body must reach the session unchanged. Recovery from too-long errors and from rejected thinking blocks is affected. Where the provider's too-long error is the trigger for compaction (summarizing a long conversation), a rewritten error means the session doesn't compact and retry. After removing the wrapper, send an oversized request through the gateway and confirm that the client gets the provider's status code and error body.